**Our Foundry setup is the Azure-hosted one, and I'd love to speed up Claude Mythos 5.2 output. Can I?**

Not on that hosting. Fast mode, Claude's premium-priced option for higher output tokens per second, is available on Microsoft Foundry through the Messages API, and the hosting determines which models have it:

| Hosting | Models with fast mode |
| --- | --- |
| Microsoft Foundry (hosted on Azure) | Claude Opus 5.5 |
| Microsoft Foundry (hosted on Anthropic) | Claude Fable 5.2, Claude Mythos 5.2 |

On Azure hosting, Claude Opus 5.5 is your fast mode choice. Claude Mythos 5.2 at fast speed needs Microsoft Foundry (hosted on Anthropic). With either hosting, fast mode model IDs end in `-fast`: call a deployment of the fast mode model and omit `speed` from the request.